# If you know Certificate Transparency: orienting to Anthropic's Access Transparency log

Engineers who have worked with Certificate Transparency or the Go module checksum database already know the technique behind the Access Transparency log, because all three are built on it. The operator only ever appends entries. As the log grows, the operator signs a checkpoint, a short statement whose Merkle tree hash commits to everything logged so far. A verifier holding a checkpoint can demand proof that the entries it covered are still there, unchanged and in order, so deleting or rewriting one of them gets noticed.

Here is how the technique applies on Claude Platform.

| Question | Answer |
|---|---|
| What is logged? | Access Transparency events of two types, `anthropic_access` and `cmek_preserve`. Each one recorded for your organization after the log's creation is appended. |
| Who gets a log? | Access Transparency is available to eligible customers. Once it is enabled, Anthropic maintains a log for the organization. |
| How is it read? | Through the Compliance API, using the key and scope that already read your Activity Feed. |
| What is the format? | C2SP tlog-tiles, an open specification: signed checkpoints plus static, cacheable tiles of hashes and entries. |
| What can you verify? | That no event was removed or altered after it was committed, using signed checkpoints and Merkle proofs. |
| How stable is the interface? | It is in beta, and endpoints and response shapes can change. |

The format matters in practice. Tiles let a client download the hashes and calculate every proof itself, and existing tooling built for tlog-tiles can parse the checkpoints, tiles, and proofs of this log.